**Rows, freshness and paging in a usage report**

Reading a token usage report means answering three questions: what was used, how current the numbers are, and whether more results remain. A 200 response from the Claude API's beta Get Token Usage By Dimension endpoint (`GET /v1/organizations/analytics/usage`) covers them at its top level. Usage rows arrive in `data`, and the export's timestamp arrives in `data_refreshed_at`, which is null when no export covers any part of the range yet. Remaining results are signaled by `has_more`, with the cursor in `next_page`. A cursor can expire after a data refresh, which produces HTTP 410.